Two geologists compare notes about bringing their old research work into Claude. One pays for a Max plan himself, and the other works at a company with an Enterprise plan. Both used Anthropic's standalone Claude Science app, which is moving into Claude on web and desktop.

The starting step is the same for each of them: go to claude.ai/move-claude-science on the computer where they used the app. That moves projects, chats, files, and project memory into Claude. Their plans differ in what may come first. Users on Pro, Max, and Ultra plans can move their work at any time, so the Max subscriber can go ahead whenever he likes. On Team and Enterprise plans, an admin may need to allow moving the work first, so his friend may have to wait for her company's admin to do that.